# Five false alarms: request differences that do not break preserved thinking

On Claude API models with preserved thinking (Claude Fable 5.2 and 5.1, Claude Mythos 5.2 and 5.1, Opus 5.5+, Sonnet 5.5+ and Claude Haiku 5.5), the `signature` of a `thinking` block records the `system` prompt, the `tools` and every earlier message. The API requires a match when the block is sent back. Developers often assume the match covers every byte of the request. These beliefs are wrong, and the `prefix_diff.py` script, which compares consecutive captured requests, ignores the same things the API does.

**"Moving a cache marker is an edit."** `cache_control` markers are not compared, so they can differ between requests.

**"Every request parameter must stay fixed."** Parameters outside `system`, `tools` and `messages` are not part of the conversation check. A separate model check decides whether the current model can read a block at all.

**"Tools must keep their positions."** The `tools` array is compared as a set keyed by name, so shuffling it is harmless. A `defer_loading` tool is skipped too, but only until a tool result, a tool-search result or a `tool_addition` names it. From then on it is compared.

**"Text must keep its exact shape."** String content and a single text block are treated as equal. Whitespace at the start or end of a text block is ignored, and so are blocks that hold only whitespace. The tolerance stops there: altering whitespace inside the text is an edit.

**"A JSON library that sorts keys will break replay."** Key order is ignored. The script's header lists smaller cases of the same kind, such as a tool field left at its default or one turn split into several messages.

Any difference outside the ignored cases counts as an edit.